**The SDK `managedSettings` option**

`managedSettings` is an SDK option through which an embedding host, meaning an application such as Claude Desktop that embeds Claude Code, can supply policy to Claude Code. In a Claude apps gateway deployment it is one of the managed sources that exist alongside the gateway's policies, and it has its own rule, as do MDM policies and `managed-settings.json`. Administrators can restrict policy that arrives through this option by using the `allowManaged*Only` locks.